`GET /v1/organizations/workspaces/{id}/rate_limits` returns the rate limits of the workspace whose ID is in the path. It is part of the Claude Admin API and supports pagination, so a single response may not be complete. The Python SDK takes the workspace ID as the argument:

```python
for limit in client.beta.organization.workspaces.rate_limits.list(workspace_id):
    print(limit)
```

In the `ant` CLI, the command is `ant beta:organization:workspaces:rate-limits list`.